How do teams building AI-native products decide on the architecture of their stacks? Three such teams, Cognition, Gamma and Harvey, took up that question together at Code with Claude in San Francisco, talking through the decisions behind what they had built. The discussion was recorded, and claude.com offers it under the session title "Building AI-native: Inside the stacks powering Cognition, Gamma, and Harvey".